**Claude Docs documents in the Compliance API**

Claude Docs documents became downloadable through the Compliance API on October 8, 2026. The download arrives as a Word file, and the capability was released in beta. It shipped on the same day that the Compliance API chat endpoints started returning chats from the unified Claude experience, also in beta, for Claude Enterprise organizations.